**No SDK here, just curl in a shell loop on Compute Engine. Who renews the Claude access token?**

Your script does. The automatic exchange and refresh loop for Workload Identity Federation comes from the Anthropic SDKs when they're given a token provider, and a shell script has no such loop.

When you trade the Google identity token at `POST /v1/oauth/token`, the response includes `expires_in`, the access token's lifetime in seconds. If the script runs longer than that, refresh on a timer and repeat the exchange to get a new `access_token`. Keep in mind that the Google identity token expires too, after roughly 1 hour, so a long run also needs a new one from the metadata server.